**Limited output, shown by a shopping assistant**

Limited output, in Claude Platform's classification of offerings, means end customers (your own customers) get only what your product allows. Listings from your catalog are one example, and answers about a customer's own bookings are another. A shopping assistant can take questions in people's own words and still be non-promptable, because all it returns is your listings. One limited side is sufficient for that classification, so long as your product enforces the limit.